**From a rejected request to an authorized one in MCP**

A tokenless request to an HTTP-based MCP server comes back as a 401 carrying `WWW-Authenticate`. Two lookups follow: the server's Protected Resource Metadata, then the authorization server's metadata. Having identified itself by pre-registered ID or metadata document and noted the issuer, the client sends the user to the authorization URL in a browser. Once login and consent are done, it checks the returned `iss` issuer value, trades the authorization code for an access token, and resends the request with that token. The Model Context Protocol (MCP, version 2026-07-28) defines this sequence as its authorization flow.